**Q: What's in the pre-market brief?**

In Anthropic's guide "The AI Investment Firm", the use case called briefing the team before market open has Claude draft a one-page brief that is ready by the time the desk arrives. The brief covers five things: overnight breaks (items that failed to match in reconciliation), fails, margin calls, escalations, and the follow-up for each break. It is one of four main middle-office operations use cases in the guide, alongside reconciliation, shared-inbox triage and checking documents against the firm's records.